On claude.ai, an Agent Skill's connectivity is not guaranteed in advance. Agent Skills are modular capabilities made of instructions, metadata and optional resources that Claude uses automatically when relevant. The network access they receive on claude.ai follows user or admin settings, and it might be full, partial or absent. An author writing a Skill for claude.ai therefore cannot assume any one of those levels. The support article "Create and edit files with Claude" has more detail.